A support ticket reached Hana, who runs an MCP server for video transcoding: a user could check a finished job by its identifier, yet the same job was missing from the overview of all jobs. Her listing code only read the active queue.

Her server implements the experimental tasks feature of the `2025-11-25` Model Context Protocol specification, whose design is preserved as a historical record in SEP-1686 (Tasks, created 2025-10-20). That proposal ties the two lookup methods together: if a requestor (the party sending requests) can retrieve a task with `tasks/get`, the same task MUST be retrievable through `tasks/list` for that requestor. Hana's fix is to have `tasks/list` cover every task that `tasks/get` would still return to that caller, including finished ones. It need not be on the first page, since listings can be paginated. In the draft specification, tasks move to the `io.modelcontextprotocol/tasks` extension (SEP-2663).